Spend, impressions and clicks, click-through rate (CTR), CPC and CPM, conversions with cost per acquisition (CPA), and return on ad spend (ROAS) make up the measures for reporting on a paid channel. Reporting on a single campaign calls for a related set: impressions and reach, CTR, conversion rate, CPA, ROAS or ROI, and a total of conversions, signups or leads. Both lists are defined in the `performance-report` skill of Anthropic's Marketing plugin, in the knowledge-work-plugins repository.